**Moving a tool-using Claude application to another cloud**

A team that reaches Claude through Microsoft Foundry today and considers Amazon Bedrock for later will find the same capability marked stable in both places: declaring tool schemas, describing the tools, and steering when Claude calls them. That holds as well for Bedrock's bedrock-runtime variant, for Claude Platform on AWS, for the Anthropic managed and Google managed versions of Claude Models on Google Cloud, and for the Claude API itself. The capability in question is called defining tools.